A freelance web developer, Malik Bailey, has inherited a client's site and suspects several problems at once: dead links, pages that don't point to each other, no structured data and no plan for new content. He dislikes switching between many separate tools.

According to its listing in the Claude plugin marketplace, the SearchFit SEO plugin handles this range of work without leaving the editor. The listing says it can audit any website for technical and on-page SEO (search engine optimization) issues, plan content strategy, generate JSON-LD schema markup (structured data added to pages), cluster keywords by intent, detect broken links, optimize internal linking and track AI visibility. Malik's list maps onto four of these: broken link detection, internal linking, schema markup and content strategy. The plugin is free and works in Claude Code.